A bakery's ordering agent loses its reasoning in two spots, and neither produces an error. One is the step where the code insists that Claude call `check_flour_stock`. The other is midway through a chain of supplier lookups, where the code switches reasoning on.

Both patterns can leave a Claude API response without a thinking block. With `tool_choice` set to `any` or to a named tool, the call is forced and the response starts with it. The fix is `tool_choice` `auto`, with the prompt saying when to call the tool, for example "check flour stock before confirming a large order."

The second spot changes the thinking setting during a tool loop. The API can drop thinking for that request, with no error. The developer moves the change so that it happens between turns.